**When an automated code review returns too few findings**

A short list of findings from a code review can come from the wording of the prompt. Phrases such as "be conservative" or "only report high-severity issues" are ones that Claude Opus 5 might take literally, which leads it to report fewer issues. A developer who still wants a narrow final list should move the filtering out of the review prompt. Have Claude Opus 5 report all issues first, and let a separate pass decide which to keep.